Picture a company whose developers call the Claude API from a Claude Console organization while other staff work in claude.ai under a Claude Enterprise organization. When both are linked under the same holder, single sign-on for the pair is set up on that holder, which is the parent organization that normally comes with Claude Enterprise. Not every Claude Console organization is arranged this way, because standing alone without a parent is also possible.